**Porting guide: moving a structured output from TypeScript to Python**

A team rewriting a Claude Agent SDK agent in Python has to translate its structured output code, the part that makes the agent return JSON validated against a schema. The concepts carry over, while the names differ.

| Concern | TypeScript with Zod | Python with Pydantic |
|---|---|---|
| Package | `@anthropic-ai/claude-agent-sdk` | `claude_agent_sdk` |
| Option name | `outputFormat` | `output_format` |
| Defining the shape | `z.object({...})` | a `BaseModel` class |
| Producing JSON Schema | `z.toJSONSchema(schema, { target: "draft-7" })` | `.model_json_schema()` |
| Parsing the response | `safeParse` | `model_validate` |

The option's contents stay the same across languages: `type` is `"json_schema"`, and `schema` is a JSON Schema object describing the output. In Python the option is an argument of `ClaudeAgentOptions`, and the resulting object is given to `query()` as `options`.

Nested data becomes one class per level. A plan with a list of steps needs a `Step` model and a field annotated `steps: list[Step]`.

```python
from pydantic import BaseModel
from claude_agent_sdk import ClaudeAgentOptions


class Step(BaseModel):
    description: str


class FeaturePlan(BaseModel):
    summary: str
    steps: list[Step]


options = ClaudeAgentOptions(
    output_format={"type": "json_schema", "schema": FeaturePlan.model_json_schema()}
)
```

Recognizing the final message also changes. Where TypeScript compares `message.type` and `message.subtype` with strings, Python tests `isinstance(message, ResultMessage)`, using the `ResultMessage` class imported from `claude_agent_sdk`. It then confirms `not message.is_error` and that `message.structured_output` has a value. With those conditions met, `FeaturePlan.model_validate(message.structured_output)` returns the typed plan, and properties such as `plan.summary` are ready to use.